**I've been reading about the research-agent demo in claude-agent-sdk-demos. I assume `/market-trends` handles market size in one part and new technology in a separate one. Have I got that right?**

You have. In the Trend Analysis Framework of the `/market-trends` slash command, which belongs to the research-agent demo in Anthropic's anthropics/claude-agent-sdk-demos repository, these are two distinct parts. Current State of the Market, the first part, takes in market size and growth rate, key players and market share, and recent significant events. Technology Trends, the third part, deals with new technologies entering the market, technology adoption curves, and disruption potential. Questions about who leads the market fall under the first, while questions about what might disrupt it fall under the third.